# Worked example: a slide-design MCP server for an Anthropic Directory

A small company builds a remote Model Context Protocol (MCP) server that uses an AI model to produce slides and diagrams, and users sign in to its hosted service. The team works through the Anthropic Software Directory Policy.

**Is the product allowed?** Software that uses AI models to generate images, video or audio is excluded unless Anthropic expressly permits it in writing. Design-focused image software is permitted when it exclusively creates visual aids: slides, diagrams, charts, UI mockups, logos or other design assets. The developer also must not offer standalone image generation as a service in Anthropic's products. The team therefore drops a planned general text-to-image tool and a text-to-speech narration tool, because non-design image models and voice models are both unsupported.

**How do users authenticate?** A remote server that connects to a remote service and requires authentication must use secure OAuth 2.0 with certificates from recognized authorities.

**Which transport?** The team picks Streamable HTTP, which remote servers should support. SSE may be supported for the time being but will be deprecated. Had the server been local, its dependencies, including packages in `node_modules`, would need reasonably current versions.

**How are tools labeled?** Names such as `create_slide` stay well within the 64-character maximum, and each tool carries all applicable annotations, particularly `readOnlyHint`, `destructiveHint` and `title`.

**What accompanies the submission?** Among other items, the team supplies a standard testing account with sample decks, verified contact information, support channels, and documentation of purpose, operation and troubleshooting. It adds three working example prompts, the minimum: build a pitch deck, draw a flowchart, and chart quarterly figures.